A founder selling ceramic cookware online wants to know whether last month's ad money turned into sales. The spending sits with two ad platforms, the site visits sit in an analytics tool, and the revenue sits in the shop's back end.

The listing for the Windsor.ai plugin in the Claude marketplace gives nearly this case as its example: a single question can compare Meta Ads and Google Ads spend with GA4 (Google Analytics 4) sessions and Shopify or HubSpot revenue. The founder could ask, "Compare last month's Meta Ads and Google Ads spend with GA4 sessions and Shopify revenue."

The listing names the plugin's uses as cross-channel reports, SEO, social media, PPC (pay-per-click advertising), CRM and ecommerce. It says the plugin works across one ad account or several, so the same approach would hold if the founder later ran a second account.